To define a multistep agentic plan and run it in Claude Code, use Workflows, released as a research preview on May 28, 2026. For long-running tasks the relevant feature is Auto mode, which opened to more users that day. Subscribers on the Max plan also saw a changed default in the same release: on Claude Opus 4.8, Claude Code now put them in fast mode.